Tomás is launching a language-learning app by himself and has never used a customer messaging platform. He has picked Customer.io and wants Claude's help with his first emails, but he wonders whether he must go and register somewhere before Claude can be linked to anything.

He doesn't need to register in advance. The Customer.io connector, listed in the Claude marketplace, accepts people who are new to the service. Its listing says: "New to Customer.io? Create your account while you connect." Tomás can choose "Add to Claude" on the listing and make his Customer.io account during that connection process. Once connected, Claude has read, write, and delete access to his accounts and workspaces through OAuth, and it can create automations, segments, and emails there.